A freight-routing agent asked for a carrier quote and for senior guidance in the same breath. The developer's loop was waiting for a pause signal, never saw one, and he wondered whether the guidance request had been dropped.

It was still pending. His agent uses Claude's advisor tool (type `advisor_20260301`, in beta with header `advisor-tool-2026-03-01`), which lets the executor model consult a higher-intelligence advisor model server-side. When a pending advisor call shares a turn with a call to a client tool, such as his quote function, the Messages API ends the response with `stop_reason: "tool_use"` in place of `"pause_turn"`.

He handles it as a client tool call: run the quote function and send back the `tool_result` blocks. The waiting advisor call then executes at the start of that next request. `"pause_turn"` appears for a dangling advisor call only when no client `tool_use` block awaits a result.